Blackthorn Forge MCP, Blackthorn's MCP server for Salesforce events, is listed with six typical requests that a user might make of Claude. Blackthorn suggests asking for the Q3 conference's registration funnel and where people drop off, cloning last year's user conference into a new event for October, and adding a dietary-restrictions question to the registration form. It also suggests asking which sponsors haven't been invoiced yet, exporting the VIP segment as a CSV, and scheduling the reminder email for everyone who hasn't checked in yet.